An energy company's developer is writing a typed parser for Claude Enterprise security results and needs to decide what an empty note on an attestation means. In the Compliance API's Security posture results response (`GET /v1/compliance/organizations/{organization_id}/security_posture`), `comments_status` explains a `null` `comment`. The endpoint returns only `not_enabled` or `not_permitted`, but the schema defines five values:

- `not_permitted`: the key lacks both `read:compliance_user_data` and `read:org_audit`; all `comment` and `attested_by` values are `null`.
- `requires_organization_key`: the key was created outside the organization, like a parent organization key; retrying is useless.
- `available`: comments were read, so `null` means none exists or it was saved moments ago.
- `not_enabled`: the endpoint returns no comments for this organization.
- `unavailable`: reading failed this time; a later request might work, though some causes persist until the customer acts.

New values can appear, so the parser's default branch should treat them as `unavailable`.